**Production readiness review for a Claude Code self-hosted environment**

This review applies to self-hosted environments, which execute Claude Code cloud sessions on runners (programs on hosts inside the organization's network). The feature is in public beta on Team and Enterprise plans and is off by default.

1. **Deployment.** Confirm that security hardening, network egress, and git credentials have each been addressed, since moving to production involves all three. Kubernetes and Compose recipes are available for the deployment itself. Runners and sessions make outbound connections, and no inbound connectivity from Anthropic is required.

2. **Agent Proxy.** Record whether runners use the self-hosted Agent Proxy, a proxy run in the organization's own network that attaches credentials from Claude Tag bundles to sessions' requests. It is in public beta and needs Claude Tag. Reviewers should know that it sends request details to Anthropic, which can contain secrets that sessions send: cookies, API keys in headers, and query-string tokens are examples. Check that the runner egress rule is applied to each runner, because only that rule stops a session from reaching other hosts directly.

3. **Service access.** List the internal services that sessions call. Each of them can verify a session's identity by validating the session token before it grants access.

4. **Image promotion.** Look for a CI smoke test in the pipeline. This end-to-end test verifies a runner image before promotion.

5. **Configuration and monitoring.** Review the CLI flags and environment variables in use, because these are how self-hosted environments are configured. Confirm that monitoring reads the metrics and the health endpoint that self-hosted environments provide.